Which chats have changed since a given date? A Claude Enterprise organization answers that by sorting on update time and setting a lower bound on the same field, since the bound must match the sort key. In cURL, with a Compliance Access Key in `x-api-key` and June 1, 2025 as the starting point:

```bash
curl --fail-with-body -sS -G \
  "https://api.anthropic.com/v1/compliance/apps/chats" \
  -H "x-api-key: $ANTHROPIC_COMPLIANCE_ACCESS_KEY" \
  -H "anthropic-version: 2026-10-21" \
  --data-urlencode "order_by=updated_at" \
  --data-urlencode "updated_at.gte=2025-06-01T00:00:00Z" \
  --data-urlencode "limit=100"
```

The endpoint being called is the Compliance API's List chats, which returns metadata for matching chats across the organization.